Before approving a new dependency, a staff engineer at a legal services company wants to read the vendor's own documentation for Zoom's pre-call device and network checks and look at working sample code. The product is the Zoom Probe SDK, and the probe-sdk skill in the partner-built Zoom plugin for Claude, in Anthropic's knowledge-work-plugins repository, cites where to find both.

The skill lists two addresses as official docs:

- https://developers.zoom.us/docs/probe-sdk/
- https://marketplacefront.zoom.us/sdk/probe/index.html

As its reference sample, the skill names the GitHub repository zoom/probesdk-web, at https://github.com/zoom/probesdk-web. The skill itself is background reference on preflight diagnostics, meaning checks run before meeting or session workflows. The engineer can take the two docs addresses for the reading and the zoom/probesdk-web repository for the code review.